Ana is building a viewer that shows remote Claude sessions as a conversation. Out of habit she loads the messages into a table and sorts by timestamp. Testers report that a tool result occasionally appears above the call that asked for it.

Her sort step is the likely cause. The Compliance API endpoint for retrieving remote session messages returns the `data` entries already ordered by transcript position. The `created_at` field is a commit timestamp, and under concurrent writes two messages can share the same value or even appear inverted. Clients should not re-sort by it.

The fix is to keep the order in which the entries arrive, page after page. If Ana stores them in a database, she can save her own running position number next to each message's unique `id` (for example `csev_abc123`) and display by that position.